**Identifying the beta behind tagged chat and session reports**

Reporting Claude usage and cost by tag across projects, chats and sessions is not yet generally available. It has beta status in the Usage and Cost Analytics API and is open to eligible Claude Enterprise organizations. A developer who needs the exact identifier for this feature, known as chat and session tags, uses the beta header value `analytics-usage-cost-2026-08-24`.